Which members an organization-owned Plugin is for is recorded in that Plugin's installation settings. An organization can read those settings, set or change one, or remove one through the Claude API, with a separate endpoint for each action:

```
GET    /v1/organizations/plugins/{plugin_id}/installation_settings
POST   /v1/organizations/plugins/{plugin_id}/installation_settings/{target}
DELETE /v1/organizations/plugins/{plugin_id}/installation_settings/{target}
```

Together these three endpoints make up the organization plugin resource named Installation Settings.